A Model Context Protocol (MCP) server may decide to ask for a user's name, email address or username through a form shown by the client, provided the user can review the request and decline it. Under the 2026-07-28 specification, such contact or profile data faces no blanket ban in form mode elicitation. The ban applies to a narrower category: secrets and credentials that grant access or authorize transactions, such as passwords and payment credentials. That category is what MCP elicitation calls "sensitive information," and it requires URL mode.